Whether ad spend, leads, new deals, won deals and won revenue moved from one week to the next can be checked in Claude by setting the most recent 7 days beside the preceding 7 days. The Windsor.ai for CRM & Pipeline plugin makes that comparison with this command:

```
/weekly-marketing-sales-summary
```